A Go developer building a chemistry homework helper types search after search into the Anthropic Go SDK repository: "backup", "retry on refusal", "alternate". He has heard that refused requests can be handled on the server side, but he does not know what the option is called.

The word to search for is `fallbacks`. That is the name of the server-side parameter for refusal fallback, the handling of a refused request, as shown in the Anthropic SDK example programs. The client-side examples take a different route: they rely on registering middleware in the SDK client.

Both kinds appear under `examples/` in `https://github.com/anthropics/anthropic-sdk-go`, and in every other Anthropic SDK repository except Rust. Since he wants the server-side approach, he opens the example that uses `fallbacks` and copies its Go syntax exactly.